**Q: We're on Claude Enterprise and have an internal tool server that isn't on the public internet. Can our staff use it from claude.ai?**

Yes, if it's a Model Context Protocol (MCP) server. The feature you want is an MCP tunnel. In Claude Enterprise, a tunnel lets you add a private MCP server as a custom connector, and your organization's members can then use that server from claude.ai. Your infrastructure team runs a few containers inside your network, and one of them connects out to Anthropic so that Claude's requests can reach the server. Anthropic has to turn tunnels on for your organization first, so begin by asking your Anthropic account team for access.